# Questions about plugins and MCP servers after Claude Desktop v6.28899.2

These answers describe the managed-configuration changes released on 2026-11-19.

**Why did a user's own MCP server stay off?**
Its name probably collided with an organization server. From this release, a server that a person added through `claude_desktop_config.json` or an extension stayed off when its name matched one listed in `managedMcpServers` or in an organization plugin. The match was loose: `acme_tools` collided with `Acme-Tools`, and `acme (prod)` collided with `acme`.

**Why did a plugin in a skills folder stop working?**
Check `userPluginMarketplacesEnabled`. In a breaking change, switching it off now usually stopped plugins kept in skills folders as well, including the hooks and servers they brought, and it stopped `/plugin-authoring`. Plain skills were unaffected and still loaded.

**The policy says `allow`, so why does the tool still prompt?**
An `allow` in `managedMcpServers[].toolPolicy` or `orgPluginSettings[].tools[].permission` did not always clear the prompt for a plugin's MCP server that Claude Code runs. The notes gave these cases:

- The organization set `allowedPluginMcpServers` or `deniedPluginMcpServers`, or set `isLocalDevMcpEnabled` to `false`, and the computer's own Claude Code managed settings either lacked `"parentSettingsBehavior": "merge"` or contained MCP server settings. Both conditions had to be right for the prompt to go.
- The task was already running when one of those two lists changed.
- A served change to those two lists was still waiting for a relaunch.
- A served policy that doesn't allow the tool was still waiting for a relaunch.